# How to set a deployment's cron schedule on Claude Platform on AWS

These steps update a Claude Managed Agents deployment, which is an agent bound to an environment, credentials, initial events and an optional schedule, by calling the beta Update Deployment endpoint with curl on Claude Platform on AWS.

1. **Build the URL.** The region belongs in the hostname: `https://aws-external-anthropic.$AWS_REGION.api.aws/v1/deployments/$DEPLOYMENT_ID`.
2. **Sign the request with AWS SigV4.** This takes the place of an Anthropic API key sent as a bearer token. Pass `--aws-sigv4 "aws:amz:$AWS_REGION:aws-external-anthropic"` and give curl the key pair with `--user "$AWS_ACCESS_KEY_ID:$AWS_SECRET_ACCESS_KEY"`.
3. **Add the session token.** It travels in its own header, `x-amz-security-token`, next to the signing options.
4. **Write the body.** A `schedule` object holds the cron `expression`, the `timezone` and `"type": "cron"`. Google Cloud (Anthropic managed) takes the same body.

Put together, the command reads:

```bash
curl https://aws-external-anthropic.$AWS_REGION.api.aws/v1/deployments/$DEPLOYMENT_ID \
    -H 'Content-Type: application/json' \
    -H 'anthropic-version: 2026-10-21' \
    -H 'anthropic-beta: managed-agents-2026-04-01' \
    --aws-sigv4 "aws:amz:$AWS_REGION:aws-external-anthropic" \
    --user "$AWS_ACCESS_KEY_ID:$AWS_SECRET_ACCESS_KEY" \
    -H "x-amz-security-token: $AWS_SESSION_TOKEN" \
    -H "anthropic-workspace-id: $ANTHROPIC_AWS_WORKSPACE_ID" \
    -d '{
          "schedule": {
            "expression": "0 9 * * 1-5",
            "timezone": "America/Los_Angeles",
            "type": "cron"
          }
        }'
```

Note that `$AWS_REGION` appears twice, once in the hostname and once in the signing string. The `schedule` field is a full replacement, so the object sent here overwrites any earlier schedule. Leaving `schedule` out of a request preserves the current one, and sending null clears it and returns the deployment to manual-only runs.